**Reading and changing an environment's work items in Python**

To see the work items that belong to an environment, a program using the Anthropic Python SDK sends GET `/v1/environments/{environment_id}/work` and receives a `SyncPageCursor[BetaSelfHostedWork]`. Adding `/{work_id}` to that path addresses one item: a GET fetches it, a POST changes it, and either request yields a `BetaSelfHostedWork`. These three operations are `list`, `retrieve` and `update` on the beta resource `client.beta.environments.work`. The same resource holds five more methods under that base path: `ack`, `heartbeat`, `poll`, `stats` and `stop`.

```python
# client: Anthropic Python SDK client; params: request parameters
items = client.beta.environments.work.list(environment_id, **params)
item = client.beta.environments.work.retrieve(work_id, environment_id=environment_id)
```